**Q: What can I send to the Claude Platform OAuth revoke endpoint? Tokens only?**

Tokens, connection IDs, or user profile IDs. The endpoint, `https://auth.claude.com/v1/oauth/revoke`, follows token revocation (RFC 7009) and additionally accepts the ID of a connection (the record of a link to your app) or of a user profile (the record in your Claude organization that stands for a customer).

Send exactly one of `token`, `connection_id`, and `user_profile_id`. Sending none, or more than one, returns `invalid_request`. A JSON body that uses a connection ID looks like this:

```json
{
  "client_id": "YOUR_CLIENT_ID",
  "client_assertion_type": "urn:ietf:params:oauth:client-assertion-type:jwt-bearer",
  "client_assertion": "JWT_FROM_YOUR_IDENTITY_PROVIDER",
  "connection_id": "ocon_..."
}
```

Claude Platform OAuth is in beta, so the parameters can change.